Marta runs operations at an architecture firm on a Claude Team plan. The partners want staff to use their work Claude account only at their desks, and so far she has relied on a polite email asking people not to open it on their phones.

The Mobile app restriction setting handles this. It lets Owners, Primary Owners, and users in custom roles with Owner access decide whether organization members can use Claude Mobile apps, and Claude in mobile browsers on phones and tablets, with their work account. Claude Desktop and Claude in a computer's browser are not affected, so desk work continues as before.

The setting is available on Team and Enterprise plans. Restricting by role is available only on Enterprise plans, so Marta's Team plan choice would apply to the whole firm. She needs to be an Owner or Primary Owner, or otherwise hold Owner access, to change it.